**We haven't picked a cloud yet. Where are Claude's thinking blocks supported, and do they qualify for zero data retention?**

Thinking blocks, the `thinking` and `redacted_thinking` entries in a Claude response, have stable status on each of these platforms:

- Claude API
- Claude Platform on AWS
- Amazon Bedrock
- Amazon Bedrock (bedrock-runtime)
- Microsoft Foundry
- Claude Models on Google Cloud (Anthropic managed)
- Claude Models on Google Cloud (Google managed)

Feature status therefore doesn't favor one of them. On retention, thinking blocks are eligible for zero data retention (ZDR), with one qualification: restrictions apply to Covered Models. Check whether the model that you plan to use is a Covered Model before relying on that eligibility.